The `Contact` write rules of the `crm-autopilot` skill (Anthropic's small-business plugin) cover four Salesforce fields and no others. `Email` is the primary identifier for lookup and dedupe and is always set on creation. `FirstName` comes from the email signature or calendar invite if available. `LastName` is the third field. `AccountId` is set only when the company is unambiguous, meaning an existing Account matches the email domain; otherwise it stays blank and the skill says so. `OwnerId`, `LeadSource` and any custom field are user-managed and are not written.